Boris Cherny, creator of Claude Code at Anthropic, called verification "the single most important thing" in closed-loop development during his Office Hours conversation with Spotify's Niklas Gustavsson. By closed-loop development he meant a setup in which an agent is given a task, may have to fan out and break the task down, and needs to do a lot of work without a human in the loop. Cherny added that a common mistake he sees is companies under-investing in how well the verification loop works.